**Which account can bill a linked customer?**

Suppose your Claude organization has several service accounts (non-human accounts that software uses to call the Claude API) and your product uses Linked billing, in beta, so that customers cover their own Claude usage. Exactly one of those accounts can bill the customers who linked to your OAuth app: the one selected in the Claude Console as that app's operator. That account is called the operator service account, and your back end calls the Claude API as it.